**Setting up and releasing SDL2 resources for Zoom video on Linux**

Cleanup of SDL2 resources in the Zoom plugin's Linux guide `raw-data-vs-canvas.md` runs in a fixed order: texture, then renderer, then window, and finally `SDL_Quit()`. Setup happens at construction, starting with `SDL_Init(SDL_INIT_VIDEO)` and continuing with a window of 1280 by 720 that the user can resize, plus an `SDL_RENDERER_ACCELERATED` renderer. Both halves belong to `SDL2VideoRenderer`, the guide's SDL2 example for displaying Zoom Video SDK raw frames.

```cpp
~SDL2VideoRenderer() {
    if (texture_) SDL_DestroyTexture(texture_);
    if (renderer_) SDL_DestroyRenderer(renderer_);
    if (window_) SDL_DestroyWindow(window_);
    SDL_Quit();
}
```